An IT administrator at a logistics firm is catching up after two weeks away and has a question from a colleague waiting in her inbox. The company marks its documents with tags such as Confidential, and the colleague wants to know whether those tags can be seen for files that staff upload to Claude.

Anthropic answered this in the Claude changelog on Dec 9, 2026. It announced that eligible Claude Enterprise organizations can get the Microsoft Purview sensitivity labels of uploaded files through the Compliance API. A sensitivity label is the marking a file carries, and Confidential is one example.

Her reply needs two conditions. The capability is in beta, and it applies to Claude Enterprise organizations that are eligible. If her company qualifies, the Compliance API is where the labels appear.